**When I move by word in the Claude Code prompt, where does it decide a word ends? I type lots of paths and snake_case names, and sometimes Japanese.**

For `Alt+B`, `Alt+F`, `Alt+D`, `Option+Delete`, and `Ctrl+Backspace`, a word is a run of letters and digits. Punctuation such as `_`, `.`, and `/` acts as a separator, so a snake_case name breaks at each underscore.

Take `src/utils/foo.ts`: pressing `Alt+B` repeatedly stops at the start of `ts`, then `foo`, `utils`, and `src`. In Japanese, Chinese, and other text written without spaces, these shortcuts still move or delete a single word per press.

This behavior applies in Claude Code v2.1.261 and later. On macOS, the three `Alt` shortcuts need Option configured as Meta.